**My request with `input_examples` went through without an error. Can I take that as proof the examples are valid and skip writing my own check?**

A successful request doesn't prove it. Every object in `input_examples`, the optional array of sample inputs on a Claude tool definition, must be valid against that tool's `input_schema`. The Claude API usually answers an invalid one with a 400 error, but the check isn't always run. In some cases, a schema containing a `pattern` being one, the API skips it, and the invalid example reaches Claude.

Validate each example against the schema yourself before sending it. Since `input_schema` is a JSON Schema object, this check can sit in your own tests and run whenever the schema or the examples change.